**Wiring a validation script to PreToolUse**

Suppose a Claude Code plugin keeps `validate.sh` in `hooks/scripts/`, next to its `hooks/hooks.json` file, and wants the script to run on the PreToolUse event. The event name becomes a JSON key whose value is an array. An entry in that array sets `matcher` to `Write|Edit` and lists a handler of type `command` with a `timeout` of 30:

```json
{"PreToolUse": [{"matcher": "Write|Edit", "hooks": [{"type": "command", "command": "bash ${CLAUDE_PLUGIN_ROOT}/hooks/scripts/validate.sh", "timeout": 30}]}]}
```

This is the sample hook format given by the plugin-structure skill in Anthropic's plugin-dev plugin.